**My understanding is that when Claude is hooked up to Cube, it uses our team's own definitions and numbers. Have I got that right?**

Yes, that matches what the Cube Software listing in the Claude marketplace says. The listing connects Claude to Cube, a financial planning and analysis platform, through the Cube MCP server, which exposes a set of tools for Claude to call. According to the listing, Claude works directly on the customer's governed Cube data. Cube's stated result is that "every answer and every change uses the same definitions, models, and numbers your team already trusts." Note that the claim covers changes as well as answers, so it applies both when Claude reports a figure and when it modifies something in Cube.